A schema that passed on Claude Opus 5.5 or Claude Sonnet 5 can draw a 400 error from Claude Opus 5.6 when it contains keywords from outside JSON Schema, because most of them are rejected under strict tool use and structured outputs. Delete them. Where a field was marked `nullable`, keep the ability to return null by pairing the field's existing schema with `{"type": "null"}` inside an `anyOf`, as with this integer field:

```json
{"anyOf": [{"type": "integer"}, {"type": "null"}]}
```